A solo developer runs a résumé-feedback site from a personal Claude Console account. He wants to pull spending figures by script, but he finds he can't create the administrator-level key that the job calls for.

The figures come from the beta Usage and Cost Analytics API, which Claude Console organizations call with an Admin API credential such as a Console Admin API key. An individual Claude Console account can't create an Admin API key. The fix is to set up an organization first, on the Organization settings page in the Claude Console at `platform.claude.com/settings/organization`. Someone whose company already has a Claude Console organization can use the Admin API with that organization.

A claude.ai Team plan is no substitute, because the Admin API isn't available to organizations on that plan.